A startup founder is testing whether Claude can call his team's private server, and the guided setup has paused at a step he must do in the browser. He needs to know where to click and what to copy.

For the manual-credentials quickstart driven by `/create-docker-mcp-tunnel` (mcp-tunnels plugin), the MCP tunnel is created by the user in the Claude Console:

1. In the sidebar, he goes to **Manage → MCP tunnels → New tunnel** and gives the tunnel a name.
2. He leaves **Set up programmatic access** off, because this quickstart uses manual credentials.
3. He opens the tunnel and finds the **Connection** section.

That section supplies two values. The **Domain** looks like `abcd1234.tunnel.anthropic.com`. The **Token** appears after he clicks the eye icon, and he then copies it.